# Timeline of an Illustrative Zoom Video SDK Web Session

This imagined session shows five Zoom Video SDK for Web events and the responses given in the Zoom plugin's event-handling guide. The order is chosen for illustration.

**A permission changes.** The app receives `device-permission-change` with `name` equal to `'camera'` and `state` equal to `'granted'`. The other possible name is `'microphone'`, and the other states are `'denied'` and `'prompt'`.

**A chat message arrives.** The event `chat-on-message` delivers `sender`, `receiver`, `message`, `timestamp` and `id`. The app prints the author's name, found at `sender.name`, beside the message.

**Cloud recording starts, pauses and stops.** Each change raises `recording-change`, and `payload.state` takes values such as `'Recording'`, `'Paused'` and `'Stopped'`. The guide's handler makes the indicator visible for the first value only.

```javascript
client.on('recording-change', (payload) => {
  const { state } = payload;
  if (state === 'Recording') {
    showRecordingIndicator();
  } else {
    hideRecordingIndicator();
  }
});
```

**The host asks for recording consent.** This request travels on a different event, `individual-recording-change`, which deals with individual recording consent and supplies `state` and `userId`. On seeing the state `'Ask'`, the app opens its consent dialog with `showRecordingConsentDialog()`.

**The session closes.** Connection state is reported by `connection-change`. In the guide, `eventHandler` is an instance of the example class `ZoomEventHandler`, whose `destroy()` method removes the listeners that the class registered. Cleanup on leaving waits for the `'Closed'` state.

```javascript
client.on('connection-change', (payload) => {
  if (payload.state === 'Closed') {
    eventHandler.destroy();
  }
});
```